**Who can give a cloud session access to their computer**

Letting a Claude Code cloud session use your computer's tools and files is possible on Pro, Max, Ultra, and Team plans, provided you started the session yourself and it is outside a project. Pro, Max, and Ultra subscribers should then check their app version against their platform. An x64 Windows machine, where the rollout is gradual, needs v19.28495.0 or later, while macOS and Linux need v5.11492.5 or later. Those numbers are versions of Claude Desktop.